Single sign-on (SSO) and domain capture are security and administrative controls included in Anthropic's Claude Enterprise plan. Anthropic groups the two together and says they let an organization securely manage user access and centralize provisioning control. They appeared in the September 10, 2024 announcement of the plan, among the controls that Anthropic said prioritize managing and protecting a company's sensitive data.